**Clean context for Agent Skills eval runs**

A clean context means that an eval run (one execution of a skill's test case) begins with no leftover state from previous runs or from the skill development process. Every Agent Skills eval run should start this way, so that the agent follows only what `SKILL.md` tells it. Environments that support subagents, such as Claude Code, provide the isolation naturally because each child task starts fresh. Where subagents are not available, use a separate session for each run.